# Questions and answers for a team adopting Claude Docs

**Which plans include Claude Docs?**
Six plans do: Free, Pro, Max, Ultra, Team, and Enterprise. Enterprise is the only one on which it is not on by default from the start.

**Our company is on an Enterprise plan. When can we use it?**
October 15, 2026 is the date it turns on by default for Enterprise plans. An owner who wants it sooner can switch it on in Organization settings > Artifacts.

**Where can people look up the shortcuts?**
Claude Docs carries its own list. Press Cmd+/ on a Mac or Ctrl+/ on Windows while focus, the spot that receives key presses, is anywhere inside a doc. The list also gives ? as a key that opens it.

**What are the basic editing keys?**

| Action | Mac | Windows |
| --- | --- | --- |
| Undo | Cmd+Z | Ctrl+Z |
| Redo | Cmd+Shift+Z or Cmd+Y | Ctrl+Shift+Z or Ctrl+Y |
| Select all | Cmd+A | Ctrl+A |

One exception matters: inside a table, Cmd+Y (Ctrl+Y) repeats the last table action.

**How do we format text?**

| Style | Mac | Windows |
| --- | --- | --- |
| Bold | Cmd+B | Ctrl+B |
| Italic | Cmd+I | Ctrl+I |
| Underline | Cmd+U | Ctrl+U |
| Strikethrough | Cmd+Shift+S or Cmd+Shift+X | Ctrl+Shift+S or Ctrl+Shift+X |
| Code | Cmd+E | Ctrl+E |

Strikethrough is the only one of these five styles with two shortcuts.